`execute_sql` and `text_to_sql` are two SQL tools included in the dbt plugin for Claude. They appear first in the tool list on the plugin's Claude marketplace page, claude.com/marketplace/plugins/dbt. The plugin they belong to lets users discover, query, run and manage dbt projects directly from Claude.

```
execute_sql
text_to_sql
```